# Host-Only and General Controls in Zoom Component View: A Comparison

Several methods on the Zoom Meeting SDK Web Component View client (created by `ZoomMtgEmbedded.createClient()`) have a counterpart that is reserved for the meeting host. The Component View skill of the partner-built Zoom plugin in anthropics/knowledge-work-plugins marks which ones are host only.

| Area | Not marked host only | Host only |
|---|---|---|
| Audio | `mute(true)`, `mute(false)` | `muteAudio(userId, true)`, `muteAllAudio(true)` |
| Video | `startVideo()`, `stopVideo()` | `muteVideo(userId, true)` |
| Meeting | `leaveMeeting()` | `endMeeting()` |

For audio, `await client.mute(true)` silences the current user and `await client.mute(false)` reverses it. Acting on someone else's audio is a host privilege: `muteAudio` targets one user by ID, and `muteAllAudio` covers everyone.

Video follows the same split. The awaited calls `client.startVideo()` and `client.stopVideo()` turn video on and off, whereas `await client.muteVideo(userId, true)`, which mutes or unmutes a given user's video, is restricted to the host.

The exit methods differ in effect as well as in permission. Calling `client.leaveMeeting()` leaves the meeting, while `client.endMeeting()` ends it and may be used by the host alone.

Three user information methods sit alongside these controls, and the skill's examples call them without `await`. `client.isHost()` checks whether the user is the host, `client.getCurrentUser()` returns the current user, and `client.getParticipantsList()` returns all participants. A host check can guard a host-only call:

```javascript
const isHost = client.isHost();
if (isHost) {
  await client.muteAllAudio(true);
}
```